A marker message where the system prompt would be, and `text` blocks with no citation metadata, are normal features of a transcript from a session run on a user's machine. Anthropic's Compliance API returns local session transcripts in this form. A broader exclusion reaches remote, cloud-run sessions as well: neither transcript type reveals how tools were defined or how MCP servers were configured.